"Which part of this old billing system is our biggest risk in production?" a site reliability engineer asks before a planning meeting. He has runtime exports for the system's main jobs.

The code-modernization plugin's `modernize-assess` command gives a rule for answering. In its optional production runtime overlay step, which applies only when telemetry exists, Claude is told to gather p50/p95/p99 for the key jobs or routes and tag each domain with its wall-clock cost and p99/p50 variance. A domain is one of the system's major functional areas, and p99/p50 compares the 99th percentile with the median. The command then has Claude call out the highest-variance domain as the operational risk.

The criterion is variance, so the domain named is the one whose p99 strays furthest from its p50. Each domain's wall-clock cost is recorded alongside it.